**When a user's or bootstrap server's value is ignored in Claude Desktop**

A value for `disableAutoUpdates` that comes from a user or a bootstrap server can have no effect on a managed computer. This occurs when the organization's mobile device management (MDM) profile for Claude Desktop contains nothing but app-behavior keys, for example `disableConnectorSignInInApp`: outside values for other such keys are then disregarded. The remedy for a Team or Enterprise administrator is to include every key in use in the MDM profile itself.